**Can a Claude API coding agent be stopped from writing to a file based on an old read of it? It edits through the shell today.**

Not through bash, which can't enforce that invariant. The fix is a dedicated `edit` tool with a staleness check: the tool rejects a write if the file changed since Claude last read it.

Suppose Claude reads a config file, a formatter then rewrites it, and Claude submits an edit built on the earlier contents. An `edit` call reaches your harness, the code that handles tool calls, as a specific action with typed arguments, so the write can be refused. A shell command making the same change is only an opaque string to the harness.